**A disagreement over the sweep in a Claude API latency search**

Two engineers tuning a Claude API code-review bot argued about the stage of their measured latency search in which model, effort and thinking are swept together. Each mix of the three is a configuration.

Ilse wanted the other speed-ups folded into the same grid. Bao objected that crossing every lever with every other is more than any real eval can pay for, which is why the search is staged per workload: caching first, the three-way sweep second, every other change once, and finally combinations (sets of changes switched on together) tried on the best configurations.

Bao, for his part, wanted to strike the larger model and the higher effort levels before running anything, since both count as paid levers. Ilse asked what they cost per task, and he couldn't say. That figure is known only after they have run. The sweep gives them the quick first pass, which uses a subset of tasks, and the cost measured in it is what they are judged on.

Both then considered saving money by dropping the current setup from the later passes, as it had already been measured. A pass, also called a run, takes a set of configurations over the same tasks, interleaved, and the baseline, meaning the current setup, is always one of them. That holds for the quick first pass and for a full pass, which covers the whole eval less any tasks set aside.

They kept the stages, let the larger model run, and left the baseline in every pass.